**`policy_attestations` spelled in each SDK**

`policy_attestations` is where a platform reads a customer's eligibility mark for Enterprise Frontier Safeguards (EFS) on a user profile. Some SDK languages name it differently:

| Language | Field |
| --- | --- |
| Java, PHP | `policyAttestations` |
| C#, Go | `PolicyAttestations` |

Retrieve the profile with the `platform-efs-attestation-2026-11-05` beta, because the field might otherwise be empty. A mark made in the Claude Console might have the type `unspecified`, and such a mark still counts.